**What "inline the schema" means for a generated MCP tool**

*Beginner question. My tool's schema has `"address": {"$ref": "#/$defs/Address"}` and someone said to inline it for Managed Agents. How?*

Generators such as Pydantic factor shared schemas into `$defs` and point at them with `$ref`. A Claude Managed Agents (beta) custom tool's `input_schema` rejects reference keywords such as `$ref` anywhere, so before declaring the tool, replace each reference with the definition it points to:

```json
{
  "type": "object",
  "properties": {
    "address": {
      "type": "object",
      "properties": { "city": { "type": "string" } }
    }
  }
}
```

Repeat this for nested references as well, since a `$ref` deep inside the schema breaks the same rule.